A commercial counsel at a furniture importer finds a clause in a freight vendor's agreement that she sees all the time in the market but that her company would rather not sign. She wonders whether it needs her boss's attention or just a round of bargaining.

The `/review-contract` skill in the Legal plugin of Anthropic's knowledge-work-plugins repository has a label for this case: YELLOW (Negotiate). The skill compares each clause with the organization's playbook, the file that records its standard positions, acceptable ranges and escalation triggers. A clause is YELLOW when it falls outside the standard position but stays within a negotiable range. The term is common in the market but is not the organization's preference, so it needs attention and likely negotiation, but not escalation. The plugin does not provide legal advice, and qualified legal professionals should review the analysis before anyone relies on it.